Reviewers of an online shop's returns assistant, which runs on Claude Sonnet 5.5, cannot tell which reasoning-loss fixes have shipped and which are still ideas. Claude Sonnet 5.5 has preserved thinking, so rewriting earlier turns invalidates the `thinking` blocks after the edit. A preserved-thinking migration makes the status visible by delivering one diff per cause, numbered in application order, each showing the break share (the share of conversations that lost reasoning) before and after.

Every diff carries one tag:

- *applied and measured*: break share and first-break turn before and after, plus the eval score where an eval exists;
- *proposed*: with the expected effect;
- *needs an eval*: a behavior-affecting fix that has no eval, safety fixes aside.

The production setting, `"error"` or `"drop_block"`, is a separate, last diff that needs explicit approval.